**Q: I'm new to this. Once a user has recorded a workflow and wants Claude to run it again, what do I send to the model?**

You send a message with three parts: the user's intent, a context block explaining the demonstration format, and the recorded screenshots. Anthropic's May 13, 2026 article "Best practices for computer and browser use with Claude" calls building this playback prompt the most important piece of its demonstration pattern, in which a recorded task is fed back to Claude as context. The message is constructed when a user triggers a saved workflow. The context block has two jobs: it tells Claude how to interpret the annotated screenshots, and how to adapt when the live UI differs from the recording. The recommendation applies to the Claude 4.6 family and Opus 4.7.